Every month, the maker of a property management tool absorbs the AI costs of one large landlord, then recovers them through a hand-built invoice. The landlord already pays Anthropic directly for Claude API usage and has asked to have these costs land on that account instead.

Linked billing fits this request. It is a feature of Claude Platform OAuth that lets a customer's own Claude organization pay for the Claude usage in your product. The landlord links its organization to the tool's registered OAuth app once, and the back end then chooses who pays on each Claude API request.

The feature is in beta, and its required beta header is:

```text
user-profiles-billing-2026-10-01
```

Because Claude Platform OAuth is a Beta Service, endpoints, parameters and behavior can change, and it might not be suitable for production use.